# Version lookup: which Claude Desktop release brought which capability

An administrator or user who knows the capability can work back to the release that introduced it. "3P" marks changes for third-party deployments, where a managed configuration selects the inference provider.

| Need | Release | Date | Area |
|---|---|---|---|
| Use Claude Opus 5.5 | v2.2553.13 | 2026-09-21 | General |
| View files in cloud sessions | v2.2553.0 | 2026-09-17 | Code tab |
| Offer a built-in browser | v2.2553.0 | 2026-09-17 | 3P |
| Timing telemetry via `claude.ai` | v2.7032.0 | 2026-09-22 | 3P |

**Model.** Support for Claude Opus 5.5 was added in v2.2553.13.

**Cloud files.** After v2.2553.0, clicking a transcript's file link in a Code tab cloud session opened the file in the app. The Files pane gained search over the session's files, and background command output appeared in the Background tasks panel.

**Browser.** The key `builtinBrowserEnabled` makes the browser available in Cowork and Code sessions. Three companion keys control the sites that Claude may open: `builtinBrowserDefaultDomainPolicy`, `builtinBrowserAllowedDomains` and `builtinBrowserBlockedDomains`.

**Telemetry.** Performance timing data is part of essential telemetry. v2.7032.0 sent it to `claude.ai` first, so essential telemetry came to need that host, and Datadog's intake hosts stayed on the network requirements list as the fallback. For most configurations `claude.ai` was already there under auto-updates or nonessential telemetry. Where `updateViaUpdatesHost` or `disableAutoUpdates` is set along with `disableNonessentialTelemetry`, the list shows it under essential telemetry.